**Getting a yes or no from the user in a Python MCP tool**

A Python MCP tool that needs a boolean confirmation must cope both with clients that can show a form and with clients that cannot. Wrapping the request in `try` and catching `CapabilityNotSupported` from `fastmcp.exceptions` covers the second group, while the first group's answer counts only when the action is `"accept"` and `result.data` is truthy. This is the canonical fastmcp elicitation pattern in Anthropic's `build-mcp-server` skill, and its request is `ctx.elicit()` on a `Context`.

```python
try:
    result = await ctx.elicit("Delete all items? This cannot be undone.", response_type=bool)
    if result.action == "accept" and result.data:
        await do_delete()
        return "Deleted."
    return "Cancelled."
except CapabilityNotSupported:
    return "Confirmation required. Ask the user to confirm deletion, then retry."
```